**Projects in Claude Cowork**

A project in Claude Cowork is a dedicated workspace that groups related tasks and has its own files, context, instructions, and memory. Classic projects behave the same in Cowork as they do in Claude. A new project made in Cowork is saved to your Claude account, which lets you continue it from another device. One exception applies: on Team and Enterprise plans without Chat and Cowork unified, a project created from an existing folder on your computer remains on that computer and isn't saved to the account.